The operations lead at a small property management firm asks her developer whether Claude can already make rent spreadsheets, owner presentations and lease letters, or whether each format must be built from scratch. The Skills cookbook's CLAUDE.md in anthropics/claude-cookbooks lists four built-in Skills, which are ready-made packages of instructions, code and resources. `xlsx` creates Excel workbooks with formulas and charts, `pptx` creates PowerPoint presentations, `pdf` creates PDF documents, and `docx` creates Word documents. A developer uses one of these pre-built Agent Skills by referencing its `skill_id`. For work that the four do not cover, such as the firm's own procedures, the developer can create a skill and upload it through the Skills API. Here, `xlsx`, `pptx` and `docx` match the three requested formats.